**Sign-in complaints that are really about money**

At the end of each month, Freya's support queue fills with developers who say Claude Desktop's Code tab is complaining about their credentials. Their accounts are fine. They have spent their allowance, and the company's LLM gateway rejects them with `403`.

The status code is misleading the app. When a gateway answers `429`, `401`, `403` or `400` at a spend limit, users can see a general error or a card about a different problem, and Code's card can hide or drop the gateway's message. For `401` or `403`, Code shows a card about credentials, sign-in, or permissions. For `400`, it shows **Invalid request**, unless the version is 20.24353.0 or later, the error's `type` is `budget_exceeded`, and its message says "budget exceeded".

Freya asks the gateway team to return `402`, which brings up a **Billing issue** card in Code with their message.